**`codeSessionRetentionIncludeSshAndWsl`: the end of a delayed deletion**

`codeSessionRetentionIncludeSshAndWsl` (Claude Desktop 18.19841.0 or later) has Claude Desktop on third-party (3P) delete an SSH or WSL Code session even when its deletion was delayed by pending work, usually once the session has been idle for the `codeSessionRetentionDays` period plus 37 days. If the app is connected to the SSH host at that point, it first ends the Claude Code process, which also stops the process's background commands. Messages waiting to be sent and unsaved edits are lost. A process that the app couldn't end can keep running on the host or in the WSL distribution.